A finance director likes the idea of a website that reshapes itself for each shopper but fears slow pages and a huge model bill. Netomi Founder and CEO Puneet Mehta says the company's Agentic Digital Experience (ADX) product delivers sub-second adaptations of the digital experience at less than 10% of the cost of running the full website through a frontier model live. He credits three technologies working together. The stream-based agentic runtime keeps interpreting what the customer is doing and what is on screen. The digital world model is a structured graph of the brand's products, content, policies, and actions and their relationships. Primed reasoning works through much of the brand's complexity in advance, so live reasoning is saved for what changes. The speed and cost figures are Netomi's own claims.